An `input_json_delta` event is the streaming event in which the Claude API sends a fragment of a tool's input. When the tool does not set `eager_input_streaming`, these events are delayed: the API keeps each parameter in a buffer until the parameter has been completely generated and validated, and it emits the deltas for that parameter afterwards. The delay grows with the size of the parameter. For a parameter of 20K tokens, the stream carries nothing for several minutes.